After writing detailed reusable instructions for Claude, a recruiting manager asks whether the company can now drop the connections that link Claude to its databases and Slack. The instructions seem to cover so much.

Anthropic's answer is no. Its article "Extending Claude's capabilities with skills and MCP servers," dated December 19, 2025, says skills do not replace Model Context Protocol (MCP) because the two solve different problems. MCP provides connectivity to external tools and data. Skills provide procedural knowledge for using that connectivity effectively. In Anthropic's words, "Most powerful workflows use both."

The manager's instructions are skills: they say which records to check and how to format the result. The connections are MCP servers, and they are what let Claude reach those records at all. She should keep the MCP servers for access and leave presentation, sequencing and workflow logic to the skills.